**Q: Our MCP client reconnects with `Last-Event-ID` after a network blip and picks up the SSE stream where it left off. That still works in stateless MCP, right?**

It does not. SEP-2575, the Final Model Context Protocol proposal created 2025-06-18, removes resumable SSE streams, meaning reconnection through `Last-Event-ID`. In that design a dropped connection implicitly cancels the request. Resuming would also force the server to keep per-request state across connection failures, which contradicts the goal of making MCP stateless by default. Workloads that must survive a drop have to use the tasks primitive instead. The SEP describes the design as accepted, and the current MCP specification and its changelog are authoritative.